To get rid of a review file in an Enterprise Frontier Safeguards (EFS) bucket right away, delete every version of it. An ordinary delete leaves a noncurrent S3 version behind, as does a replacement or an expiry, which lets a customer look back at what a case said earlier. A summary's noncurrent version lasts 3 days at most. For cases, notices and the customer's responses, it lasts for another full period of `ReviewExpiryDays`, the CloudFormation parameter for review-file expiry.